**Server-side and client-side fallback: what each does after the retry**

Server-side fallback and client-side fallback are two ways on Claude Platform to have another model answer a request that the requested Claude model refused. Neither stops working once that single reply arrives. Each one also holds the following turns on the model that produced the reply, by a different means:

| Fallback type | How later turns stay on the answering model |
| --- | --- |
| Server-side | Sticky routing |
| Client-side | Fallback state |

Claude Haiku 5.5 has no server-side fallback, so the first row doesn't apply to it.